**Q: I came across something called Endgame in the Claude marketplace. What does it actually do?**

Endgame is a plugin listed in the Claude marketplace at claude.com/marketplace/plugins/endgame. According to its listing, it lets you use your Endgame customer and prospect context inside Claude. The tasks it names are preparing for meetings, writing follow-ups, reviewing pipeline and calls, mapping stakeholders and summarizing customer evidence, and the list ends with "and more." So the common thread is account work that draws on what Endgame holds about your customers and prospects, such as getting ready for a prospect meeting or recapping one afterward. The listing page has an "Add to Claude" link.